The Zoom MCP connector for Claude Cowork was launched by Zoom on April 9, 2026. An MCP (Model Context Protocol) connector links Claude to an outside tool, and this one delivers AI Companion meeting summaries and action items alongside transcripts and smart recordings. Teams can use their Zoom conversations to create agentic workflows in Cowork. Users add Zoom from the connector directory in Claude's settings.